A search engineer wants to run the Claude Cookbook's MongoDB Atlas recipe for Claude Managed Agents over lunch, but she has no account with an embeddings provider and expects the vector search to fail without one.

It won't fail. The recipe's seed fixture, its example data, ships with precomputed embeddings, so the notebook runs with no provider configured.

Later, when she wants the live-embedding and reranker paths, she sets one of two keys:

- `MDB_ATLAS_API_KEY`, for the MongoDB Atlas AI endpoint, which serves both `/v1/embeddings` and `/v1/rerank`.
- `VOYAGE_API_KEY`, for the `voyageai` SDK.

One key is enough. To add the reranker as a second stage, she also sets:

```bash
ENABLE_RERANK=1
```

The provider is optional, while `MONGO_URI` and Anthropic API access remain required in either case.